Webhook handlers that track started, succeeded and failed runs of a Claude Managed Agents (beta) scheduled deployment see only the runs fired by the cron schedule. When a teammate triggers the deployment by hand with the Python call `client.beta.deployments.run(id)`, no `deployment_run.*` event arrives. The attempt is still written down as a deployment run record, available from `GET /v1/deployment_runs?deployment_id=...`. Such a record can be told apart from a scheduled one, whose trigger type is `"schedule"`, because it carries `trigger_context.type: "manual"`.